Where a session ran mostly decides which Compliance API path a Claude Enterprise reviewer queries. For a conversation that ran on the user's own machine, the path is `/v1/compliance/apps/sessions/local`, the local session endpoints. For one that ran in an Anthropic-managed cloud environment, it is `/v1/compliance/apps/sessions/remote`, the remote session endpoints. Two beta-covered cases also land in the remote family without needing an Anthropic-managed environment: Claude Tag on a self-hosted runner pool, and the new projects experience in any location.